Last month, Dana, the Primary Owner of a regional hospital's Claude Enterprise organization, activated HIPAA compliance under "Data and privacy" in organization settings and accepted Anthropic's Business Associate Agreement (BAA). She then told the IT staff that Claude Code and Cowork on their own computers were taken care of too.

One step remains. "The HIPAA configuration" is a distinct configuration that the Primary Owner applies to Claude Code (local mode) and Cowork (local mode), and applying it is separate from enabling HIPAA for the organization. Until Dana applies it, members can still use both products where an Owner has turned them on, but Cowork is not covered. Claude Code in the terminal or in Claude Desktop's Code tab is covered at that stage only through zero data retention (ZDR), which is for qualified accounts. Dana should apply the configuration to both products.